**Q: How do I drain the old beta MCP tunnel's pods on Kubernetes, and what if the wait never finishes?**

For an install of a Claude Enterprise tunnel marked "This is a beta tunnel," scale to zero and wait for the gateway pods to be deleted, after the old connectors are removed. On Argo CD, turn off automated sync first. Use the old install's own name (default `mcp-tunnel`), never `mcp-tunnel-3`, which is the new install.

```bash
kubectl -n mcp-tunnel scale deployment/mcp-tunnel --replicas=0
kubectl -n mcp-tunnel wait --for=delete pod --timeout=330s \
  -l app.kubernetes.io/instance=mcp-tunnel,app.kubernetes.io/component=gateway
```

The wait gives up after 330 seconds. If it times out, run `kubectl -n mcp-tunnel get pods` and look for a stuck pod before running the commands again.